Hobbyists ask an aquarium-care app about water chemistry, and each answer draws on one long species guide. As a workaround, the developer keeps the PDF in server memory and attaches the whole thing to every outgoing request to Claude.

Claude Platform's Files API removes that repetition. The guide is uploaded a single time, and the upload returns an ID. Later Messages API requests name the file by that `file_id` in a content block, so the PDF itself does not travel again. In TypeScript the block looks like this, where `uploaded` is the result of `client.files.upload`:

```typescript
{
  type: "document",
  source: { type: "file", file_id: uploaded.id },
}
```

The guide's content is still billed as input tokens when a message uses it. One platform condition applies: the Files API is not available on Amazon Bedrock or Google Vertex AI, so an app running Claude there cannot use this approach.